**`ActionsManager.loadTemplate()` and its dynamic import**

`loadTemplate(filename)` is the private method with which `ActionsManager` loads one action template, a TypeScript file exporting a `config` and a `handler`, in the email-agent demo of anthropics/claude-agent-sdk-demos (Actions Specification v2). It joins the file name to the actions directory and brings the module in with a dynamic `import()`. The path passed to the import has a query string appended, `?t=` followed by the current timestamp from `Date.now()`.

```typescript
const filePath = join(this.actionsDir, filename);
const module = await import(`${filePath}?t=${Date.now()}`);
```